**A silent change when only the model ID is swapped**

Replacing Claude Sonnet 5.5 with `claude-sonnet-5-6` can alter a setting that the code never mentioned, without any error to flag it. Requests that ran at `high` by default now run at `medium`. Anyone who wants the old value has to ask for `high` in the request. That alone doesn't reproduce the old behavior, since identical levels don't yield the same amount of thinking across the two models, so trying multiple levels on real tasks is the recommended check. The setting in question is effort.